`client.Beta.Messages.NewToolRunner` builds a tool runner in the Claude API's Go SDK, a beta helper that runs the tools Claude calls and manages the conversation. Its arguments are a slice of `anthropic.BetaTool` and an `anthropic.BetaToolRunnerParams`, which contains the message parameters and the `MaxIterations` bound. `NextMessage(ctx)` steps the runner, and a `nil` message means the conversation is complete. `getWeather` is a previously defined tool.

```go
runner := client.Beta.Messages.NewToolRunner(
	[]anthropic.BetaTool{getWeather},
	anthropic.BetaToolRunnerParams{
		BetaMessageNewParams: anthropic.BetaMessageNewParams{
			Model:     anthropic.ModelClaudeOpus5_6,
			MaxTokens: 1024,
			Messages: []anthropic.BetaMessageParam{
				anthropic.NewBetaUserMessage(anthropic.NewBetaTextBlock(
					"What's the weather in San Francisco?",
				)),
			},
		},
		MaxIterations: 10,
	},
)

for {
	message, err := runner.NextMessage(ctx)
	if err != nil {
		log.Fatal(err)
	}
	if message == nil {
		break
	}
}
```